# Case study: what survives an interruption in Claude Code

A developer uses Claude Code to watch a release. The setup has a self-paced loop (`/loop check the deploy`, where Claude chooses each interval), an hourly task and a 3pm one-time reminder scheduled through the `CronCreate` tool, a background Bash command and a monitor. Three different interruptions lead to three different recoveries.

**The background session crashes.** The developer had backgrounded the session so that it would run without a terminal. Its process goes down, and the self-paced loop's next wakeup comes due during the outage. The loop stops. Once the process starts again, a notice in the transcript says that the wakeup won't fire. The fix is a reply to the session asking Claude to keep the loop running.

**The session ends and is resumed at 4pm.** The developer runs `claude --continue` (`claude --resume` behaves the same way here).

| Item | After resuming |
| :- | :- |
| Hourly `CronCreate` task | Restored, unless it has expired |
| 3pm one-shot reminder | Not restored, because its time has passed |
| Self-paced loop | Restart it by rerunning `/loop check the deploy` |
| Background Bash command | Not restarted; ask Claude to start it again |
| Monitor | Not restarted; ask Claude to start it again |

**The developer exits between turns with `Exit and stop tasks`.** That choice discards the session-scoped tasks, so a later resume doesn't bring them back. Any loop lost this way is restarted by running its earlier `/loop` command after resuming.